A podcast-transcription company has just retired a vendor tool that could authenticate only with an API key. Its replacement invites and removes members of the Claude Console organization with an access token that has the `org:admin` scope. The migration checklist has one open question: what to do about the permission an admin granted for the old tool.

That permission is **Allow API keys to perform sensitive actions**. It's an exception to the default that blocks every type of API key from sensitive actions in the Claude Admin API, meaning requests that can change access, weaken protections, or move data. It should be turned off once nothing needs it, because while it's on, someone who finds a leaked key can perform those actions.

An admin turns it off on the Console's Security page. Afterward, a sensitive action sent with an API key gets a 403 with `api_key_sensitive_actions_disabled`.